**Q: How many rivals does the initiating-coverage skill study, and does it stick to companies selling the same thing?**

It identifies 5-10 competitors and goes beyond like-for-like rivals. Step 4 (Competitive Intelligence) of the company research task in the initiating-coverage skill, part of the equity-research plugin in Anthropic's anthropics/financial-services repository, spans three types. Direct competitors have the same products or markets, indirect competitors offer substitute solutions, and emerging competitors are disruptors. The step also checks the 10-K annual report for the company's own list of competitors. Each competitor is then researched through its website and, if public, its SEC filings, noting key products, positioning and differentiators. Market share is estimated if data is available.